**Q: I'm curious about the reasoning rather than the file format. What questions does the Clinical Trial Forecast skill think a trial's odds of success depend on?**

A: According to the `forecast_scope.md` prompt of the Clinical Trial Forecast skill, in Anthropic's anthropics/life-sciences repository, the model's parameters typically rest on five questions:

1. The control-arm response under this design and population.
2. How much of the earlier-phase effect will carry into this trial, judged from precedent pairs in the class and indication.
3. The design, analysis and powering of the trial.
4. Safety, tolerability and operational risks that could end it.
5. The bar for success, both regulatory and clinical.

The prompt presents these as the typical report sections, which Claude adapts to the trial being forecast.